**An Agent SDK allowlist that has no effect**

Dmitri is building a support-triage app on the Agent SDK. His agent uses HTTP hooks, which send web requests at points in Claude Code's lifecycle and can insert environment variables into request headers. He passed a list of permitted variable names through the SDK's `managedSettings` option, yet the list changes nothing.

That list is `httpHookAllowedEnvVars`, and Claude Code ignores it when it has entries and arrives through `managedSettings`. Dmitri should pass it in the SDK's `settings` option instead, with this content:

```json
{
  "httpHookAllowedEnvVars": ["MY_TOKEN", "HOOK_SECRET"]
}
```

After the move, the usual rule holds for covered hooks: a hook can use a variable only if both its own `allowedEnvVars` and the `httpHookAllowedEnvVars` list, merged across settings files, name that variable.